**Does the gateway need extra work to show allowances?**

Sunita consults for two clients who both want employees to see their remaining allowance inside Claude Desktop. One client runs a Claude apps gateway with a spend limit. The other built its own LLM gateway. She needs to estimate the effort for each.

The first client's gateway needs no further setup for users to see limits under **Settings > Usage**. The second gateway must answer Claude Desktop's usage request by serving `GET /api/oauth/usage` under its base URL and replying `200` with that user's limits, for example:

```json
{
  "limits": [
    {"kind": "session", "percent": 42, "resets_at": "2027-01-05T15:00:00Z"}
  ]
}
```

Here `session` is a 5-hour limit. Sunita also checks how people authenticate, because with a static API key or the `x-api-key` auth scheme, Claude Desktop doesn't request the limits.